`error.details.error_code` is the place in the response body where List Bundle Domains reports its endpoint-specific error codes, such as `api_key_scope_missing`. List Bundle Domains is the beta Claude API endpoint that lists the hosts a Claude Tag Bundle allows or blocks. Those specific codes are not its only failures: like any method, it can also return the general Claude API HTTP errors.